**Q: My conversations with Claude reach about 100,000 tokens. In dollars, what's the penalty for changing instructions or effort the cache-breaking way?**

Anthropic measured that size on the Messages API with Claude Fable 5.1, Claude Opus 5.5 and Claude Sonnet 5.5. The cached conversation was about 100,000 tokens and held the model's first reply with its thinking. Each change was sent both ways.

Editing the system prompt cost up to $1.26 USD, about 25 to 50 times the same text sent as a mid-conversation system message. Changing effort at the top level cost up to $1.02 USD, 20 to 40 times changing it in a message. Either change sent in a message cost at most $0.026 USD. Per-message effort is in beta, and model support for both forms needs checking.